**I'm new to Entra. Claude Desktop on 3P shows `AADSTS50011` on some machines when people sign in with the system account picker. What did I get wrong?**

The account picker belongs to the OS identity broker, the operating system's built-in Microsoft sign-in component. During a brokered sign-in, `AADSTS50011` or `AADSTS900971` points to the broker redirect URI for that platform: either it's missing from your Entra app registration, or it doesn't exactly match the required value. Go to **Authentication → Mobile and desktop applications** in the registration and add or correct it. Each platform you deploy to needs its broker redirect URI registered there, so check the one for the affected machines.